Investigating the incident a second time is not part of writing the postmortem in Anthropic's "Ship Your First Managed Agent" workshop. The investigator agents' findings already sit in `/workspace/findings/*.json`, and the report begins from those files. If team memory holds conventions for postmortems, the report follows them. Both instructions are given in the build section of the skill named postmortem-report.